**What the TypeScript MCP tutorial client does at launch**

The TypeScript client from the Model Context Protocol (MCP) "Build an MCP client" tutorial is a command-line chatbot that links Claude to an MCP server. On launch it does three things in order. It starts the server and connects to it, it lists the tools that the server makes available, and it opens an interactive chat session. In that session the user enters queries, sees tool executions, and gets responses from Claude.